**Q: Before I leave a big Claude fan-out running overnight, what keeps one bad worker from ruining the batch?**

The Python orchestration mode example for the Claude API has two safeguards, one for hangs and one for errors.

For hangs, every API call a subagent makes passes `timeout=REQUEST_TIMEOUT_SECONDS` to `client.messages.stream`, with the constant defined as:

```python
REQUEST_TIMEOUT_SECONDS = 600
```

The timeout bounds each individual request. A dropped connection thus degrades the one subagent that owned it, and the run as a whole does not stall.

For errors, the fan-out isolates each subagent. Its `run_one` wrapper catches `Exception` around the call and returns an error string in place of that subagent's result, so the run carries on instead of ending.